**Runbook: feeding 1920x1080 screenshots to a Claude computer use agent**

A computer use loop on the Claude API captures the screen, returns the capture to Claude as a `tool_result`, and acts on the coordinates Claude picks. This runbook assumes a 1920x1080 display and a standard-tier model, meaning any Claude model outside the group of Claude 4.7 and later. That tier accepts at most 1568 px on the long edge and 1568 visual tokens per image.

**Step 1: Confirm that the capture is oversized.** An image costs `ceil(width / 28) * ceil(height / 28)` visual tokens. Here that is 69 × 39 = 2691, and the width is also past the edge limit.

**Step 2: Know what your tool version does with it.** Under `computer_toolset_20260801` or `browser_toolset_20260801`, an over-limit screenshot in a `tool_result` is rejected. Earlier computer tool versions shrink it as they would any image. Both cases call for the same remedy, which is resizing on your side.

**Step 3: Resize to 1456x819.** This is the size Claude itself would choose on the standard tier, at 52 × 30 = 1560 tokens. Scaling the long edge to the limit gives 1568x882, which costs 56 × 32 = 1792 tokens and is still too large.

**Step 4: Send the resized capture.** Sending an image already at its final size is the most reliable approach, since Claude's coordinates are then valid on that image as returned.

**Step 5: Scale up before clicking.** The real screen is still 1920x1080.

```python
screen_x = x * 1920 / 1456
screen_y = y * 1080 / 819
```

A click at (364, 273) in the resized capture lands at (480, 360) on the display.